How a self-hosted Claude Managed Agents server picks up its agent identity configuration depends on the deployment and on what changed. On Kubernetes, or when only settings or key files were touched, follow the usual steps for applying a change to the settings file. For the initial setup in the Compose stack, a restart is not the step to use: go to the directory containing the Compose file and run `docker compose up -d`.